A 200 response with a stop reason is what the Claude API returns when safeguards on Claude Fable 5.2, Fable 5.1, or Fable 5 block a request and fallbacks have not been configured. Fallbacks re-run a blocked request on another Claude model, and on the API they are opt-in. Because the status code is 200, it does not reveal the block. The stop reason is the part of the response that signals it.